**Q: What does an M5Stack board's serial port look like on each OS?**

The m5-onboard skill in the cwc-makers plugin, which flashes and provisions M5Stack ESP32 devices, lists these forms:

- **macOS:** `/dev/cu.usbmodem1101` for native USB, or `/dev/cu.usbserial-XXXX` for a board with a CH9102 bridge chip.
- **Linux:** `/dev/ttyACM0` for native USB, or `/dev/ttyUSB0` for a UART bridge.
- **Windows:** `COM3`, `COM4` and so on. Device Manager → Ports shows the number if you are unsure.

Native-USB boards include the Cardputer, Cardputer-Adv and CoreS3, while the Basic, Fire, Core2 and StickC use a UART bridge. Use the exact name that the skill's `detect.py` port-discovery script reports.